A small team's Claude Code activity for one day may fit entirely within a single response from the Claude Code Analytics API. Such a response signals that nothing remains to fetch: the flag for further pages reads `false`, and in the documented single-page example the cursor is `null`. Those two values arrive in the top-level fields `has_more` and `next_page`. The third and last top-level field, `data`, is an array holding the usage records. A larger organization sees `has_more` set to `true` instead, along with a cursor in `next_page` that leads to the following page.